Confirm runs, in an eval-driven search for a cheaper Claude configuration, are fresh eval repeats of the chosen model tier and effort level, under criteria registered in advance. Their mean cost and mean score are the figures a report should publish. Numbers from the round that selected the winner, or from the best end of a spread, flatter the result. In one measured migration on a frontier-hard eval, the confirm's means gave a 43% cut against the old-model baseline, while the cheapest run during selection had shown 48%.